**Worked example: one MCP conformance scenario before and after `Final`**

This example follows a hypothetical Standards Track proposal, SEP 1234, under the rules of SEP-2484. SEP-2484 is the Model Context Protocol (MCP) Process proposal created 2026-03-27, now Final and kept as a historical record of the accepted design.

**While SEP 1234 is `Accepted`.** The sponsor must ensure that a conformance scenario is written and asks the SEP author to do it. The author reads the conformance repository's CONTRIBUTING guide and writes the scenario in TypeScript, the language in which scenarios are authored. While coding the check `sep-1234-baz-rejected` for "MUST reject requests with invalid `baz`", the author notices that the wording is ambiguous. Discoveries like this are why authors are often best placed for the job, since the fix costs less before `Final`.

**After `Final`.** A contributor adds a check for another edge case, and it merges to the main branch. SDK tier percentages under SEP-1730 (SDK Tiering) do not move, because assessments run against a pinned conformance release instead of the repository tip. The check begins to count when the next tiering assessment adopts a newer release.

**An objection.** An SDK maintainer believes that the new check demands something the specification does not say. Tests are subordinate to the specification text, so if the maintainer is right, the test is a bug and the specification stands. Ordinary issue triage usually settles the matter by fixing the test, clarifying the specification, or closing the dispute with a rationale.

**If they cannot agree.** Should the SDK maintainer and the conformance maintainers differ fundamentally on the meaning of the text, either side may go to Core Maintainers alone for a ruling, although escalating together is preferred.